Every month Ingrid, who runs a small bookkeeping practice, pastes the same long note into Claude: reconcile first, then categorize, use these defaults, and format the summary like last time. Her staff each keep their own slightly different copy of the note.

Skills in a Claude plugin replace that habit. A skill teaches Claude a workflow, such as the order of the steps, the defaults to apply, and what good output looks like. A plugin is the package that her staff add to Claude once.

Each skill is written as a `SKILL.md` file inside the plugin. The file has frontmatter and instructions, and a skill can also come with reference files and scripts. Ingrid would put her month-end sequence and defaults into the instructions and supply a model summary as a reference file.